Nobody at a craft-brewery ordering platform can say which version of its Claude agent's setup is live. The configuration was entered by hand in one-off commands, and the only record is a chat thread.

Agents and environments on the Claude API are relatively static resources, so they work well as files under version control. The team keeps agent definitions in `agents/`, environment definitions in `environments/`, and the `claude-lock.json` file in the same repository. The Anthropic CLI (`ant`) then syncs those files:

```sh
ant apply
```

A developer can run that command by hand, or the team can have CI run it. When the agent needs a closer look, they inspect and debug it from a terminal with `ant`, using calls such as `list` and `retrieve` or the `--debug` flag.